`urlencode` from `urllib.parse` assembles the query string of the authorization URL in the Python example for Sign in with Claude (Claude Platform, beta). `AUTH` is `"https://auth.claude.com"`, while `CLIENT_ID` and `REDIRECT_URI` belong to your app. The random inputs come from `secrets`, and `authlib` hashes the PKCE verifier.

```python
import secrets
from urllib.parse import urlencode
from authlib.oauth2.rfc7636 import create_s256_code_challenge

state = secrets.token_urlsafe(32)
nonce = secrets.token_urlsafe(32)
code_verifier = secrets.token_urlsafe(64)
code_challenge = create_s256_code_challenge(code_verifier)

query = urlencode(
    {
        "response_type": "code",
        "client_id": CLIENT_ID,
        "redirect_uri": REDIRECT_URI,
        "scope": "openid email",
        "state": state,
        "nonce": nonce,
        "code_challenge": code_challenge,
        "code_challenge_method": "S256",
    }
)
authorize_url = f"{AUTH}/oauth/authorize?{query}"
```